# The life of one conversation in the assistant-ui quickstart

This timeline follows a chat through Anthropic's assistant-ui quickstart for Claude Managed Agents, a browser-based spreadsheet analyst in the claude-quickstarts repository. A session is the server-side Managed Agents object that holds one conversation.

**Page load.** The sidebar fills through `/api/sessions`, the route that handles list, create and archive against `/v1/sessions`. Behind the sidebar is a `RemoteThreadListAdapter` in `lib/managed-agents/session-list-adapter.ts`. It wraps `client.beta.sessions.list()` and uses a `metadata` tag to keep only the sessions that this quickstart created.

**First message.** assistant-ui calls the adapter's `initialize()`, which runs `sessions.create()`. From here on the thread id and the session id are one string. The opening message also retitles the session server-side, giving the sidebar and the Anthropic Console an identical name.

**During the chat.** The thread opens `/api/sessions/{id}/stream`, an SSE connection, first. Text goes to `/api/sessions/{id}/messages`, which sends a `user.message` event. Uploads go to `/api/sessions/{id}/files`, which uses the Files API plus `resources.add`. Approval clicks go to `/api/sessions/{id}/confirm`, which sends `user.tool_confirmation`.

**Server killed and restarted.** Nothing is lost, because no conversation was ever stored in the app.

**Reopening the chat.** `/api/sessions/{id}/events` serves the replay. The result of `sessions.events.list()` passes through the app's reducer, the function that turns an event log into messages, and the tool calls, approvals, denials and chart are rebuilt from that log.

**End of life.** The sidebar's dropdown offers archive and delete, which map to `sessions.archive()` and `sessions.delete()`.